**Safe to paste an Okta-style issuer config and point it at Google?**

*A teammate gave me this block for the settings file of our self-hosted Claude Managed Agents server. We use Google, so I planned to swap the URL and keep the rest.*

```yaml
auth:
  issuers:
    - name: okta
      issuer_url: https://login.example.com/oauth2/default
      audiences: [api://cma-server]
      roles:
        - group: cma-admins
          role: admin
        - group: "eng-*"
          role: developer
```

Don't reuse those `roles` entries with Google. The block is a correctly shaped issuer entry, mapping `cma-admins` to `admin` and groups matching `eng-*` to `developer`. But providers such as Google and GitHub Actions sign tokens for all their customers under a single issuer URL, so outsiders can obtain a token for your audience.

With such a provider, set `groups_claim` to a claim whose values only your callers hold, list each value exactly and in quotes with no wildcards, delete the other `roles` entries, and leave `default_role` unset.